The description field of the cost endpoint, `/v1/organizations/cost_report`, is where code execution shows up in Claude Platform's legacy Usage and Cost API. Its costs are grouped under the label `Code Execution Usage`. The other endpoint of that API, `/v1/organizations/usage_report/messages`, reports token consumption and does not include code execution. Both endpoints require Admin API credentials and are supported for Claude Console organizations.